Transcripts on Claude Platform, the readable copies of prompts and responses produced under Enterprise Frontier Safeguards (EFS), don't include the platform's system prompt or output schemas. The platform here is the business serving a customer with Claude. Text that it adds to user messages is handled differently and does show up. The system prompt still shouldn't carry secrets, because a customer who holds the bucket and sends requests might infer it.